# Schema notes: storing Claude Enterprise plugins in a warehouse table

These notes explain column choices for a table loaded from `GET /v1/organizations/plugins` in the Plugins API, which serves Claude Enterprise organizations only.

**One row shows what members get.** `display_name`, `description`, `manifest_version`, `content_scan`, `components`, and `reach` all describe the served version, so the loader needs no per-version calls for them. Keep both `served_version_id` (what members are served) and `latest_version_id` (the newest version); each starts with `pluginver_`. The `reach` column takes `contained`, `privileged`, `remote`, or `null`.

**`manifest_version` is nullable and has no unique constraint.** Values can repeat, and uploads are never turned away over their declared `version`. A single leading `v` or `V` is removed, so `"v1.4.0"` arrives as `"1.4.0"`. Expect `null` when the version was not declared or not recorded, when the remainder starts with a non-digit (`"latest"`), when it exceeds 64 characters, or when it holds anything besides ASCII letters, digits, `.`, `+`, and `-`.

**`description` is not capped at 500 characters.** That limit applies to an uploaded manifest, but the API can return one skill's full description instead, which may be longer.

**Do not validate rows against `plugin.json`.** For a plugin synchronized from Git, its entry in `marketplace.json`, the file that lists the marketplace's plugins, sets `name` and may also set `displayName`, `description`, and `version`.

**`components` goes in a child table** with columns `type`, `name`, and `description`. Entries arrive in the type order `skill`, `mcp_server`, `command`, `agent`, `hook`, `cli`, then by name. The meaning of `name` varies: manifest key for an MCP server, triggering event for a hook, executable name for a CLI. Those three types never carry a description. The whole field is `null` when components were not recorded, so keep a flag for that case.